An organization that keeps its own library of plugins and skills got a new way for members to come across them on 2026-08-25: Claude Desktop began suggesting items from that library in chat. This was reported for third-party (3P) deployments, and the version that introduced the suggestions was Claude Desktop v1.37937.0.